Whimsical's plugin for Claude includes a group of resource tools and a pair of comment tools among the 24 tools in its Claude marketplace listing. The six resource tools are `get_resources`, `create_resource`, `copy_resource`, `move_resource`, `update_resource` and `delete_resource`. The two comment tools are `get_comments` and `edit_comment`, and the listing also says that users can respond to comments without leaving their conversation with Claude.